**`cachePoint` in the system list**

Adding a `cachePoint` entry to the `system` list caches a system prompt for Claude on Amazon Bedrock. The entry is appended after the system text, since prompt caching saves the work done on content before the cache point. In Python, with the prompt text shortened:

```python
system = [
  {"text": "You are a senior software..."},
  {"cachePoint": {"type": "default"}}
]
```

Follow-up requests with identical content before the cache point can read the stored work instead of reprocessing it.